Listing projects in the new projects experience through analytics came to the Anthropic CLI (`ant`) as a beta feature on 2026-12-03. The version that carried it was 2.16.0. Users who wanted flags for color in `ant` got them from that release as well, in the form of a pair named `--color` and `--no-color`.